To log or time the request that the Anthropic SDK sends to a fallback model after a refusal (`stop_reason: "refusal"`), pay attention to where your interceptor is registered. It must come later in the registration order than the built-in refusal-fallback middleware, the component that issues the resend for `client.beta.messages` calls (Python spelling). Middleware placed earlier wraps the refusal-fallback middleware and isn't run for the fallback request, while middleware placed later handles that request too.